Subagents, the agents that a model delegates work to, can account for a large part of what a Claude Fable 5.2 session costs. The amount of delegation varies with your harness, meaning the software that runs the model, and with your tasks. In an agentic coding product whose prompts invite delegation, Claude Fable 5.2 delegates readily.